The Activity Feed of the Compliance API does not record ordinary activity while the Compliance API is off, and there are two exceptions to that rule. One is the `org_compliance_api_settings_updated` activity for the disable itself, written when the setting is changed in Claude Console. The other is Access Transparency events, which are still recorded for organizations enrolled in Access Transparency.